An office manager asks Claude in a claude.ai chat to order supplies. The vendor's connector shows a form for the cost center, she leaves to look it up, and the form is gone when she returns. She reports it to the vendor's developer.

That form is an MCP elicitation request, which a remote MCP server sends to get input from the person during a tool call. In a Claude chat conversation, on specification version 2026-07-28, the developer should plan for 90 seconds to answer. Past the time limit, Claude withdraws the request, and the server gets either `cancel` or no second call, so it must handle both outcomes.

Short forms that people can complete in that time fit best. After `cancel`, the server should return an ordinary result saying that the request wasn't answered, so that Claude can tell the person.